Revyl is a plugin that appears in the Claude marketplace on claude.com. It has two main jobs. The first is browsing Revyl Atlas, which the listing describes as a team's shared record of how its app behaves. The second is running live iOS and Android cloud devices, which a user can do from Claude once the plugin is connected.